SEP-1024, the Model Context Protocol (MCP) proposal created on 2025-07-22, defines what a consent dialog must contain. An MCP client that supports one-click configuration MUST display a clear dialog before executing any command to install or configure a local MCP server. The dialog shows three things: the exact command that will be executed, without truncation; all arguments and parameters; and a clear warning that the operation may be potentially dangerous. The current MCP specification supersedes this finalized record where requirements have since changed.